**What checklist justifies preserving a sampling setting in a 1.x upgrade?** I'm writing team guidelines for moving to the `anthropic` Python SDK 1.x and want a clear test for `temperature`, `top_p` and `top_k`.

Make removal the default, and require all three of these before making an exception:

1. After the upgrade, the code still sends API version `2023-06-01`. Version `2026-10-21` rejects these parameters on every model.
2. The call pins a model that accepts the parameter, such as Claude Sonnet 4.6.
3. The code visibly depends on the setting, for example through a documented determinism requirement or an A/B test on temperature.

A call that misses any one of them loses the argument. For those that pass, record which calls kept a setting so reviewers can see the exceptions.